**Topics Versus Datasets in the PopHIVE Public Health Data Plugin**

The Claude marketplace listing for the PopHIVE Public Health Data plugin describes its contents twice. A short summary names broad topics for which the plugin gives near real-time data from PopHIVE dashboards. A longer description names particular datasets and, in some cases, where they come from. Setting the two side by side shows how they line up.

| Topic in the summary | Data named in the description | New in the listed version? |
|---|---|---|
| Immunizations | Childhood immunization data from CDC NIS and Epic Cosmos | Not listed as new |
| Respiratory diseases | Respiratory disease surveillance from multiple CDC systems | Not listed as new |
| Chronic conditions | Chronic disease prevalence data | Not listed as new |
| Hospital capacity | Hospital capacity dataset | Yes |
| Injury/overdose rates | Injury and overdose deaths dataset | Yes |
| Youth mental health trends | Youth mental health emergency department visits dataset | Yes |

Half of the six topics match datasets that the listed version added: hospital capacity, injury and overdose deaths, and youth mental health emergency department visits. The other half match data that the plugin includes without being marked as additions.

Two further inclusions have no topic of their own in the summary. The description of PopHIVE Public Health Data also names wastewater monitoring and Google Health Trends, placing them in the same sentence as the CDC respiratory surveillance and the chronic disease prevalence data.